Lead Follow-Up for GoHighLevel, MakeBox's plugin in the Claude marketplace, does more than draft replies to leads who are waiting. It also finds leads that went quiet, sets follow-up reminders, and shows which leads replied. These three jobs sit alongside its drafting of SMS and email messages, which go out only once the user approves them.